# A `cat` command with no input in Claude Code

Without anything to read, a `cat` command could sit waiting indefinitely. If Claude writes one in a Claude Code session, have it supply input to `cat` or drop that command altogether. The message that identifies this problem says the command `has nothing to read, so it could wait forever`, and the same fix works in the CLI, the Desktop app and cloud sessions.